# Decision guide: global or regional Claude endpoints for PHP and Ruby apps on Amazon Bedrock

Two routing options exist for Claude on Amazon Bedrock's `bedrock-runtime` endpoint, and you pick one through the prefix of the model ID alone. `global.anthropic.claude-opus-4-6-v1` goes to the global endpoint, and `us.anthropic.claude-opus-4-6-v1` goes to a regional endpoint, also called CRIS.

| If you want | Choose | Trade-off |
|---|---|---|
| Maximum availability through dynamic routing | `global.` (recommended) | No pricing premium |
| Traffic routed through one geography | A regional prefix such as `us.` | 10 percent premium on Claude 4.5 and later models outside AWS GovCloud |

A regional choice comes with two conditions. The prefix that replaces `global.` must be one that the model takes, and the request has to go to an AWS region inside that prefix's coverage: `us-west-2` suits `us.`, and `ap-southeast-2` suits `au.`.

In PHP, one client serves both options, and only the `model` argument differs:

```php
<?php

use Anthropic\Bedrock;

$client = Bedrock\Client::fromEnvironment();

$message = $client->messages->create(
    maxTokens: 256,
    messages: [['role' => 'user', 'content' => 'Suggest a recipe title']],
    model: 'global.anthropic.claude-opus-4-6-v1', // or 'us.anthropic.claude-opus-4-6-v1'
);
```

Ruby offers two constructors. Called with no arguments, `Anthropic::BedrockClient.new` reads the region from the `AWS_REGION` environment variable. Passing `aws_region:` states the region in code, which makes the match with `us.` visible:

```ruby
require "anthropic"

client = Anthropic::BedrockClient.new(aws_region: "us-west-2")

message = client.messages.create(
  model: "us.anthropic.claude-opus-4-6-v1", # "global.anthropic.claude-opus-4-6-v1" for global
  max_tokens: 256,
  messages: [{role: "user", content: "Suggest a recipe title"}]
)
```

Whichever route you take, check the SDK version. The latest Anthropic SDK sends API version `2026-10-21` by default, which models numbered 4.6 or lower, including Claude Opus 4.6, don't support on Bedrock. Such requests can return a 400 error, so keep and pin an SDK version from before that default.